A hospital pharmacist reviewing a draft protocol wants to see how the study drug enters the body, spreads, breaks down and leaves. For this early compound, some of those figures may not exist yet.

The clinical-trial-protocol skill in Anthropic's healthcare plugin handles this in part C3, Pharmacology, of the Drug Background, about 40 lines long. Both of its topics carry the condition "if known." Claude covers pharmacokinetics under four headings:

- Absorption: bioavailability and Tmax (time to peak concentration)
- Distribution: Vd (volume of distribution) and protein binding
- Metabolism: CYP enzymes and metabolites
- Excretion: t1/2 (half-life) and renal or hepatic elimination

Pharmacodynamics is covered as dose-response, time course and target engagement. Because of the "if known" condition, the skill asks for these values only where data on the compound exists.